A DevOps contractor switches a client's servers back to fetching code on their own and expects the git login he saved months ago to be waiting in the home directory. It isn't there.

The servers are runners in a Claude Code self-hosted environment (public beta on Team and Enterprise plans). They had been using the Anthropic git proxy, where Anthropic serves git for sessions. While `--use-anthropic-git-proxy` was set, the runner deleted the global git config of the user it runs as, with no backup, so any credential stored there is gone.

With the proxy off, the runner needs credentials that work without a prompt for every git host its sessions use. That includes github.com, which Anthropic previously handled. The contractor can ship the credentials in the runner image, or handle the initial clone with a `checkout` lifecycle hook.